Everything is deployed and the runtime reports ready, but a student working through a demo sees no code being written and wonders what starts the agent. For the Canopy demo app in Anthropic's archived riv2025-long-horizon-coding-agent-demo repository, CLAUDE.md gives three actions. The first creates a GitHub issue asking for the app described in BUILD_PLAN.md:

```bash
gh issue create --repo KBB99/riv2025-long-horizon-coding-agent-demo --title "[MVP] Canopy Build" --body "Build the Canopy app as specified in BUILD_PLAN.md."
```

The second is adding a rocket reaction to the new issue. The third runs the "Agent Builder" workflow and passes it the number of that issue:

```bash
gh workflow run "Agent Builder" --repo KBB99/riv2025-long-horizon-coding-agent-demo -f issue_number=<ISSUE_NUM>
```

These steps follow the infrastructure deployment, image push, runtime update and `make reset`. Once the workflow is triggered, Claude Code is told to show the user the monitoring commands.